Importing from Claude for Government Web (the web app) into Claude Desktop has an account condition with two parts. First, you must have had an account on the web app. Second, the work email address on that web account must match the address on your account in Claude Desktop. During the import, Claude Desktop displays an email address so you can check that it is your work address.